**Troubleshooting: ``Invalid `signature` in `thinking` block``**

*Symptom.* A Claude API request that includes earlier thinking blocks fails with a 400 whose message begins ``messages.N.content.M: Invalid `signature` in `thinking` block``.

*First step: read past the opening clause.* Two different problems share that beginning, and the next sentence separates them.

*Case A: the message continues "The block is bound to a different conversation."* This is the history-editing check, seen on Claude Fable 5.2, Claude Mythos 5.2, Claude Fable 5.1, Claude Mythos 5.1, Claude Opus 5.6, Claude Sonnet 5.6 and Claude Opus 5.5. Something that preceded the block has changed since the model wrote it: an earlier message, the list of tools, or the system prompt. The error goes on to suggest removing the block or setting `thinking.block_binding.prefix_mismatch_behavior` to `"drop_block"`. If your request lacked the beta header, the message also includes a sentence naming it. It may name the first changed message as well, which is the quickest lead for finding the edit.

*Case B: no such sentence appears.* The signature has been tampered with. That is a 400 in every case, and no value of `prefix_mismatch_behavior` changes the outcome, so setting `"drop_block"` will not get the request through.

*What does not help in Case A.* Resubmitting the unchanged body fails every time, so a backoff loop only repeats the error. Seeing the failure come from `count_tokens` is not a separate bug, since that endpoint can return this 400 too.

*What does help in Case A.* Delete the block at the reported path along with each later thinking block, then make one retry. When the history contains `role: "system"` messages or back-to-back messages of one role, delete all thinking blocks instead.